**Are password fields visible to Claude during a saved sign-in?**

Password fields are hidden from Claude when a stored login is used in a browser task, and the job of filling in the password falls to the browser itself. Anthropic described this arrangement on Dec 18, 2026, in its changelog for Claude. It belongs to the beta feature called saved logins for Claude's browser tasks, which lets a user save a login so that Claude can sign in for them the next time.